**Memory ID (`BetaManagedAgentsMemory`, Amazon Bedrock, beta)**

The ID of a memory is what you pass to retrieve, update or delete it in the Claude API's beta memory endpoints on Amazon Bedrock. A memory, typed as `BetaManagedAgentsMemory`, is a text document at a path inside a memory store, and the Create a Memory response includes its `id` field. The ID is stable: when the memory's path changes, the ID stays the same.